**Restoring the link between Claude Code and Chrome**

To get Claude's browser tools working again, begin by comparing sign-ins: the Claude in Chrome extension and Claude Code need the same claude.ai account and the same organization. After that, close and reopen both Chrome and Claude Code, and use `/chrome` to reconnect. In an organization with IP allowlisting, a failure that survives these steps can mean that traffic to `bridge.claudeusercontent.com` is being refused. These steps address the Claude Code error "Browser extension is not connected".